# Support reply: why a $15 session budget ended slightly above $15

**The customer wrote:** "Our Claude Managed Agents deployment starts one research session per request. We gave it a $15 budget. One session paused a little over $15, and the deployment's total is far above $15. Is the budget broken?"

**Reply.** Both observations match how session budgets work.

*The small overage.* A session budget is a hard stop on one session's spend, set as a dollar cap whose amount is given in cents: "1500" is $15, just as "500" is $5. The session pauses with `stop_reason: budget_reached` at the cap or a fraction past it, so the final figure can land slightly above the number you chose.

*What was counted.* The cap applies to list cost, which the platform meters from tokens, web searches and session running time. If your own estimate included only tokens, the searches and running time are missing from it. The platform does the enforcing, and the budget works on any model that has a list price.

*The larger total.* A deployment applies the same budget to each session it starts. Twenty sessions each carry their own $15 cap, so together they can spend about $300. The limit that stands behind all of this is the workspace spend limit, the final backstop.

*The paused session.* Raise its budget and it resumes.

You also asked whether `max_tokens` could replace the budget. It cannot: `max_tokens` limits the length of a single response, while the session budget limits the spend of a whole session. Set each one where it applies.